**I've been firing off tasks to Claude in Slack all week and now I'm buried in threads waiting on me. Shouldn't more threads mean more gets done?**

Only up to the rate you can review them. Claude Tag runs as many threads as you start, but each thread that needs your judgment has to pass through you, one after another, so your capacity doesn't grow with the thread count. Keep the number of threads matched to your review rate. Three conventions help. Give each project one channel, so its threads and context stay together. Review several threads in one sitting instead of scattering them across the day. Mark finished threads with a ✅ reaction and tell your digest routine to skip them.